**Q: Someone told me there's a prebuilt Cloud Monitoring dashboard for Claude Code that I can just copy. Is that true?**

Yes. It is called the Claude Code Monitoring template, a ready-made dashboard for Google Cloud Monitoring, and you can copy it directly from within the Cloud Monitoring console. The template takes Claude Code's OpenTelemetry metrics and presents them in a single view covering adoption, coding activity, token usage and estimated spend. With it you can follow usage and costs by user and by model as you roll out Claude Code on Google Cloud. The spend it shows is an estimate drawn from Claude Code's telemetry.